**Claude Desktop SSH remote sessions: where the engine runs**

An SSH remote session in Claude Desktop runs the Claude Code engine on the SSH host, the machine that the user connects to. The engine does not run on the user's device, the computer where the app is installed. This placement changes two things for anyone who relies on MCP servers or hooks: the machine on which each one runs, and which of their files and secrets end up on the host.